File path determines the order of attachments when a claude.ai project is in the new projects experience, the one where Claude runs the work in remote sessions. For other projects, the Compliance API returns the earliest attachment first, going by `created_at`, and uses `id` to order attachments with the same timestamp. Projects likewise come back earliest-created first. Claude Enterprise organizations see these orderings in List projects and List project attachments.